# Worked example: watching one conversation's spans in a Ruby terminal

A developer building a recipe assistant wants to see what tracing data the Anthropic Ruby SDK produces for a Claude API call. In OpenTelemetry, a span is the record of one operation, and a tracer provider is the object that spans are created through. The script below sends one message to `claude-opus-5-6` and prints each span to the console.

```ruby
require "anthropic"
require "opentelemetry/sdk"

OpenTelemetry::SDK.configure do |config|
  config.add_span_processor(
    OpenTelemetry::SDK::Trace::Export::SimpleSpanProcessor.new(
      OpenTelemetry::SDK::Trace::Export::ConsoleSpanExporter.new
    )
  )
end

client = Anthropic::Client.new

message = client.messages.create(
  model: "claude-opus-5-6",
  max_tokens: 1024,
  messages: [{role: "user", content: "Suggest a soup that uses leeks."}],
  request_options: {open_telemetry: {conversation_id: "conv_42"}}
)
```

**Loading.** Two libraries take part, so the file starts with two requires: `"anthropic"` for the client and `"opentelemetry/sdk"` for tracing.

**Registering.** The `OpenTelemetry::SDK.configure` block registers the tracer provider. Its position matters, because registration has to happen before the first call that should be traced. With the block in place, the script creates an ordinary `Anthropic::Client.new` with no arguments.

**Printing.** Console output comes from the span processor added inside the block. A `ConsoleSpanExporter` is handed to a `SimpleSpanProcessor`, and that processor is handed to `config.add_span_processor`. Both classes live under `OpenTelemetry::SDK::Trace::Export`.

**Labelling the conversation.** The conversation ID is supplied with the individual request. It goes into the `request_options:` argument of `client.messages.create`, inside an `open_telemetry` hash, under the key `conversation_id`. Here the value is `"conv_42"`, and a call made for another conversation would carry its own ID in the same place.